A pull request for a farmers' market vendor-signup assistant lands in review, and the reviewer flags one line as unfinished. The assistant is supposed to open web forms and click through them, yet the request declares a single tool with no name and no list of actions.

The line is complete. It enables Claude's browser use tool, which takes exactly one object in the `tools` array of a Messages API request:

```json
"tools": [{"type": "browser_toolset_20260801"}]
```

No `name` field belongs in this entry, because the `type` is all it needs. From that one object Claude receives 27 member tools by default, meaning individual actions such as `navigate` and `left_click`. The signup application still has to run each of those calls against a browser of its own, since the toolset is client-side.